**Q: We keep link sharing tight on our Claude Design projects, so I assumed nothing in them can be seen beyond those settings. Is there any event that says otherwise?**

A: There is one. The Compliance API records `design_project_artifact_published` when a Claude Design project's content is published as a claude.ai artifact. Publishing makes a snapshot of one of the project's files viewable outside the project's sharing settings, so those settings alone don't tell you who can see that content. Link-sharing changes are a separate type, `design_project_sharing_updated`. To find the artifact publications, query the activity feed with this filter and keep paging until `has_more` is `false`:

```
GET /v1/compliance/activities?activity_types[]=design_project_artifact_published
```